Whenever Hana runs the Claude Code shortcut she built for her accounting firm's spreadsheet exports, her laptop's fan speeds up. She would like to see what the machine is doing while the shortcut runs.

For this, the plugin-dev plugin's command-development skill (anthropics/claude-plugins-official) describes resource usage testing in its testing guide for Claude Code slash commands. The method needs two terminals, one for Claude Code and one to monitor it:

```bash
# In terminal 1:
claude --debug

# In terminal 2:
watch -n 1 'ps aux | grep claude'
```

The second line repeatedly lists the running processes that match `claude`, so changes are visible while the work happens. With both terminals open, Hana executes her slash command in the first and watches the second. The guide names three things to observe during execution: memory usage, CPU usage and process count.